The MCP "project" scope introduced in Claude Code 0.2.50 let users add MCP servers to .mcp.json files and commit those files to their repository. It was a new scope, distinct from the earlier one of the same name, which version 0.2.49 had renamed to "local". Claude Code is Anthropic's agentic coding tool that works in the terminal and understands a codebase.